**We operate several SPIRE trust domains. Can they share a single issuer registration at Anthropic?**

Register one federation issuer per trust domain. Every SPIRE trust domain signs tokens with its own keys and has its own OIDC Discovery Provider, the helper that publishes `/.well-known/openid-configuration` and a JWKS endpoint for those keys. In Workload Identity Federation for the Claude API, each domain therefore becomes a separate issuer.

Attach each federation rule, through its `issuer_id` (an `fdis_...` value), to the issuer that owns the SPIFFE IDs it matches. A rule for `spiffe://prod.example.com/ns/inference/sa/worker`, for example, belongs to the issuer registered for the `prod.example.com` trust domain.